**Q: I'm laying out warehouse columns for Claude usage data. Which metrics does each row carry, and how do I tell how current the pull is?**

`GET /v1/organizations/analytics/usage`, part of the beta Usage and Cost Analytics API, returns rows in a `data` array. Next to it sit `has_more`, a `next_page` token and a `data_refreshed_at` timestamp, which is the field to store for freshness. Every row has a `usage` object shaped like this:

```json
{
  "uncached_input_tokens": 1284500,
  "cache_creation": {
    "ephemeral_1h_input_tokens": 0,
    "ephemeral_5m_input_tokens": 215300
  },
  "cache_read_input_tokens": 3200000,
  "output_tokens": 891000,
  "total_tokens": 5590800,
  "server_tool_use": {
    "web_search_requests": 12
  },
  "requests": 4210
}
```

That makes eight numeric columns. Three are nested and need flattening: the two counts under `cache_creation` and `server_tool_use.web_search_requests`. Dollar amounts come from the separate cost endpoint.